While matching Claude API spending against the company card, a startup's cofounder finds an entry in the Console's billing list with no matching payment at the bank. He suspects a charge that hasn't posted yet and sets money aside for it.

On closer reading, the entry is an expired credit grant, meaning credits given to the account that have since expired. The Invoice history section of the Console, available to users with the Admin or Billing role, lists expired credit grants even though they aren't charges. Since the entry isn't a charge, there is no card payment to match it with and nothing to reserve. When reconciling Claude API costs from Invoice history, he should separate expired credit grants from the actual invoices and receipts and count only the latter as spending.